`model_context_window_exceeded` and `server_timeout` share one instruction in the Claude Messages API: treat the response as truncated. The first of these `stop_reason` values means the response filled the model's context window. The second is in beta and means the API ended a request with Resumable Messages enabled at or before its server timeout. Resumable Messages (beta) let one turn span several requests, so after `server_timeout` the turn should be resumed if `stop_details.resumption` has the type `available`. Requests using that feature also follow its steps for `model_context_window_exceeded`.